An analyst, Mei, builds a report that matches each Claude Code prompt to its API calls. Some turns show every row twice. Those turns belong to a developer who types follow-up messages while Claude is still running tools.

The cause is that `prompt.id` is not unique among Claude Code's OpenTelemetry `user_prompt` events. When Claude Code takes a prompt from the queue during a turn, it logs a `user_prompt` event with `delivery.mode` set to `mid_turn`, and that event carries the `prompt.id` of the running turn. Joining on `prompt.id` then repeats the turn's rows for each such event.

Mei fixes the report by joining only `user_prompt` events that have no `delivery.mode` attribute, since the attribute is not set when a prompt started a turn. The `delivery.mode` attribute requires Claude Code v2.1.324 or later.